Retrying will not help a key that the Claude Compliance API rejects with `Missing required scopes. Got: ['read:compliance_org_settings'] Needed one of: ['read:compliance_org_data', 'read:org_audit']`. This 403 `permission_error` comes back every time such a key calls `GET /v1/compliance/organizations/{organization_id}/settings`. The only scope that the key holds grants nothing and is no longer a choice for new keys, because `read:compliance_org_settings` is retired.